`/regulatory-legal:policy-diff` and `/regulatory-legal:gaps` are two commands in the regulatory-legal plugin of Anthropic's Claude for Legal repository. The first runs the policy-diff skill, which diffs (compares) a regulatory change against the policy library. The second opens the gaps tracker, which shows what has been flagged and not closed. The skill behind `/regulatory-legal:gaps` carries a different name from its command: it is called gap-surfacer.